**We're a child org under a parent organization. When I read our Compliance Settings, am I seeing our own status or the parent's?**

It can be either. An organization that has a parent organization and calls the Claude API's `GET /v1/organizations/compliance_settings` reads a `state` inherited from the parent's configuration. The exception is when the Compliance API is on for your organization by itself, in which case `state` reads `enabled`.

So a result of `{"type": "enabled"}` in `state` can come from the parent's configuration or from the Compliance API being turned on for your own organization. The response holds only `type` and `state`, so it reports the resulting value without naming where it came from.